Having sent the agent exactly one prompt, Hana, a junior developer at a travel startup, is puzzled that it went through several rounds of work before answering. She had planned to write code that prompts it again after every action.

In the Claude Agent SDK for TypeScript and Python, each of those rounds is a turn, meaning one pass through the agent loop. Claude produces output, and if that output includes tool calls, the SDK executes them and the results feed back to Claude automatically. This happens without yielding control back to the application's code, so Hana does not need to prompt again between steps. Turns continue until Claude produces output with no tool calls, and then the loop ends and the final result is delivered. One prompt can therefore span many turns.